The IB Terminology Reference, a file of the ib-check-deck skill in Anthropic's pitch-agent plugin (anthropics/financial-services), prefers three template phrasings for growth narratives in investment banking (IB) materials. They are "Demonstrated track record of X% revenue CAGR", "Consistent margin expansion over [period]" and "Proven ability to generate organic growth". CAGR means compound annual growth rate; X and [period] are placeholders.